Colleagues working in claude.ai ask to use a Model Context Protocol (MCP) server with Claude, and it turns out that the server can be reached over the internet today. Asking the Anthropic account team for Claude Enterprise MCP tunnel access is unnecessary here, since tunnels are meant for servers kept in a private network. Connect the internet-reachable server directly by adding it in claude.ai as a custom connector.